A part-time developer who helps a small company is wary of chat-built automations, because he expects to inherit messy code when something needs attention. He wants to know whether the vendor cared about code quality when picking a model. In the case of CodeWords, Anthropic's case study says that its maker, Agemo, chose Claude for its code generation capabilities. Co-founder Osman Ramadan described the design: "By building the agentic architecture around Claude, we designed Cody, our AI workflow builder to excel at producing clean, community-adopted code that aligns with our best practices." Cody is the AI workflow builder in CodeWords, and the best practices that Ramadan mentioned are Agemo's own.